The supervising attorney of a busy consumer protection clinic wants students to receive a more complete starting draft and learn by correcting it. She asks how far the AI will go if she allows that.

In the legal-clinic plugin of Anthropic's anthropics/claude-for-legal repository, she would set `pedagogy_posture` to `assist` in her supervisor guide. Under `assist`, the `memo` skill tells Claude to produce the memo scaffold and fill what can be filled, which means the IRAC scaffold (Issue, Rule, Application, Conclusion) and a framework rule statement. Claude flags items for student review, and the student edits and learns by reviewing.

There is a fixed limit. The skill always leaves the `[STUDENT ANALYSIS]` and `[STUDENT CONCLUSION]` blocks blank by design, even in `assist`. Her students still write the application and the conclusion.